**Developer briefing: storefront work in the Subbly Ecommerce Toolkit**

**What it is.** The Subbly Ecommerce Toolkit is a Claude marketplace plugin that links an AI assistant with the Subbly ecommerce platform. According to its listing, it serves to manage a store's products, bundles, subscriptions, customers, orders, coupons and webhooks, and to build custom storefronts. The two tools it names for storefront building are the Subbly SDK and the cart widget.

**Where the code help sits.** Six components appear on the listing: `subbly`, `subbly-cart-and-checkout`, `subbly-catalog`, `subbly-coupons`, `subbly-customers-and-orders` and `subbly-store-insights`. The one described as helping to write storefront code is `subbly-cart-and-checkout`, and its subject is the Subbly cart and checkout.

**Names to know.** The description of `subbly-cart-and-checkout` includes two identifiers:

- SubblyCart.js is the hosted cart widget, and the component helps with code that loads it.
- `useSubblyCart` is used to add items to the cart. The five kinds named are products, plans, variants, bundles and surveys.

**The neighbouring component.** Putting an item in the cart is separate from defining it. `subbly-catalog` is the component that creates and changes the store's offerings, which include variants, plans, prices, one-time products, subscription products and gift cards. It also covers bundles in fixed and build-your-own forms, such as kits and subscription boxes. A developer who needs a new plan or a different price is doing catalog work, while a developer who needs storefront code that adds that plan to the cart is doing cart and checkout work.